**Q: Screenshot naming convention in the Canopy build plan?**

Screenshots are organized by issue, following the pattern `screenshots/issue-$ISSUE_NUMBER/<name>-<hash>.png`. The Canopy build plan, part of Anthropic's archived `riv2025-long-horizon-coding-agent-demo` repository, asks for the name to be descriptive kebab-case (lowercase words joined by hyphens) saying what the screenshot shows. A short unique hash follows it, generated with this or something similar:

```bash
$(date +%s | tail -c 7)
```

The plan gives two examples of finished paths for issue 87: `screenshots/issue-87/homepage-initial-a1b2c3.png` and `screenshots/issue-87/counter-test-d4e5f6.png`.